**The MCP skills proposal has a "Deferred Features" appendix. Are those optional features I can implement if I want?**

No. The features in that appendix are not part of the extension. In SEP-2640, the Model Context Protocol (MCP) Skills Extension created on 2026-04-23, "Deferred Features" records things that appeared in earlier revisions and were removed before review concluded.

Each feature stays on record together with the objections that removed it. The purpose is that anyone who later proposes bringing one back starts from those objections and does not have to rediscover them. The feature recorded there is archive distribution, meaning pre-packed tar or ZIP copies of a whole skill directory, which the Core Maintainers removed. Read the appendix as background on why the design looks the way it does.